**Q: Here's one I can't categorize. A supervisor reviews an aging report each period to assess reserves, but the system produces the report. Is that manual or automated?**

The audit-support skill in Anthropic's finance plugin gives it a category of its own: an IT-dependent manual control. The skill defines these as manual controls that rely on the completeness and accuracy of system-generated information, and supervisor review of a system-generated aging report to assess reserves is one of its examples. The others are management review of a system-generated exception report, reconciliation using system-generated trial balance data, and approval of transactions identified by a system-generated workflow.